A code review of OpenTelemetry setup for the Anthropic Go SDK should look for two registrations. Code that has only the tracer provider line, shown below, is incomplete if Claude API spans are expected to join the app's trace, because the SDK sends no `traceparent` header in that state.

```go
otel.SetTracerProvider(provider)
```

The missing half is the propagator, the component that writes trace context into request headers. It is added with `otel.SetTextMapPropagator`:

```go
otel.SetTextMapPropagator(propagation.TraceContext{})
```